**Giving one working skill to colleagues**

Once a custom skill works, members of a Claude Team or Enterprise plan can pass it along by itself, without building a plugin. Make sure first that its instructions and scripts are simple enough for others to review, since the people receiving it ought to understand what it does by reading it. Then open the skill from your skills list and use the controls it has in common with plugins: **Share** for specific people, or **Publish to org** for the organization.